**How to roll out OpenTelemetry configuration for Claude Code to a team**

On Claude Code v2.1.282 or later, a committed `.claude/settings.json` or a `.claude/settings.local.json` can't carry a telemetry rollout. Use the `env` block of managed settings, the settings your organization deploys.

1. **Collect the switches and content choices.** Project and local settings can't set `CLAUDE_CODE_ENABLE_TELEMETRY`, the beta pair `CLAUDE_CODE_ENHANCED_TELEMETRY_BETA` and `ENABLE_ENHANCED_TELEMETRY_BETA`, `OTEL_RESOURCE_INCLUDE_HOST` (adds the machine's name and ID), or the content variables `OTEL_LOG_USER_PROMPTS`, `OTEL_LOG_ASSISTANT_RESPONSES`, `OTEL_LOG_TOOL_CONTENT`, and `OTEL_LOG_TOOL_DETAILS`.

2. **Collect the destinations.** The same files can't set `OTEL_LOGS_EXPORTER`, `OTEL_METRICS_EXPORTER`, `OTEL_TRACES_EXPORTER`, `OTEL_EXPORTER_PROMETHEUS_HOST`, or `OTEL_EXPORTER_PROMETHEUS_PORT`. Generic and per-signal `OTEL_EXPORTER_OTLP_*` names ending in `_ENDPOINT`, `_HEADERS`, `_PROTOCOL`, `_CERTIFICATE`, `_CLIENT_KEY`, or `_INSECURE` are blocked too, `OTEL_EXPORTER_OTLP_METRICS_HEADERS` for example.

3. **Move the ones you use into managed settings.** This fragment moves the endpoint:

```json managed-settings.json
{
  "env": {
    "OTEL_EXPORTER_OTLP_ENDPOINT": "https://collector.example.com"
  }
}
```

4. **Know what a repository can still switch off.** It may set `none` for the three exporter selectors, and an off value such as `0` for `OTEL_LOG_USER_PROMPTS`, `OTEL_LOG_TOOL_CONTENT`, and `OTEL_LOG_TOOL_DETAILS`. That beats the same variable in user settings. It doesn't beat managed settings, a `--settings` file, or the launch environment, so a value you deploy as managed stays in force.

5. **Expect the timing.** Managed and user `env` values apply at startup, and again in a running local session when a saved change alters the merged `env`. Values from `--settings` apply at startup.